**One call or two to get a full conversation with its attachments?**

*First time with the Compliance API on Claude Enterprise. What does each chat endpoint actually give back?*

Plan on two steps. List chats (`GET https://api.anthropic.com/v1/compliance/apps/chats`) returns metadata only: fields such as `id`, `name`, `created_at`, `updated_at`, `deleted_at`, `href`, `model`, `organization_uuid`, `project_id`, `user` and `tags`.

Message content, attached files and inline artifacts (structured documents Claude generates inside a chat) come from Get chat messages, which you call once per chat ID. Authenticate with a Compliance Access Key that has `read:compliance_user_data`:

```bash
curl --fail-with-body -sS \
  "https://api.anthropic.com/v1/compliance/apps/chats/claude_chat_01H5CWunD7RpVJ5bHa8RCkja/messages" \
  -H "x-api-key: $ANTHROPIC_COMPLIANCE_ACCESS_KEY" \
  -H "anthropic-version: 2026-10-21"
```